`client.beta.sessions.threads.events.stream`, in the Python SDK for Claude Managed Agents (beta), opens the event stream of one session thread, where a single agent of a multiagent session works. This stream is the place to observe a subagent's tool call that the server denied under the `auto` permission policy. The event and the error tool result appear there only, with no copy cross-posted to the primary thread (the session-level stream). The denial doesn't halt the subagent.

```python
with client.beta.sessions.threads.events.stream(
    thread.id,
    session_id=session.id,
) as stream:
    for event in stream:
        print(event.type)
```